**How to set up the Grafana (self-hosted) plugin in Claude Code**

These steps connect Claude Code to a Grafana instance using the Grafana (self-hosted) plugin from the Claude marketplace. They apply to self-hosted Grafana and to Grafana Cloud instances, since the plugin works with both.

1. **Have Docker available.** Docker is a requirement. The plugin runs the official `grafana/mcp-grafana` Docker image, which contains the Grafana MCP server, the component that gives Claude Code its Grafana tools. That server runs on your own computer.
2. **Get a Grafana service account token.** The token is the second requirement, and the role behind it decides what is possible. The Viewer role provides read access. The Editor role enables write operations.
3. **Install the plugin and configure it.** Two values are needed: your Grafana URL and the service account token.
4. **Write a prompt in natural language.** The marketplace listing suggests "Show me all dashboards related to API latency" and "List all active incidents and their current status". Both only look things up. Another of its examples, "Create an alert rule for when error rate exceeds 5%", writes to Grafana, which is what the Editor role is for.

For help with configuration, the plugin includes a second item called `grafana-mcp-tools`. It covers installing, configuring and using the Grafana MCP server (mcp-grafana) effectively. Among its topics are setup via Docker or binary, environment variables, CLI flags, choosing tools, RBAC (role-based access control) and best practices.